**Finding out why a Claude Code `env` setting had no effect**

Someone adds a variable to `env` in Claude Code settings and sees no change. One possible cause is that the environment the session was launched from already sets the same variable, in which case the settings value is ignored. Claude Code 2.1.281 (September 23, 2026) made this cause easier to confirm by naming the variables ignored this way. The place to look for those names was the debug logs.